A bookkeeper who has never asked Claude to analyze accounts wants to know what he must hand over, what he must decide and what comes back.

The analyzing-financial-statements skill in Anthropic's claude-cookbooks repository lays out three steps. The first, Input Data, is his job: he provides financial statement data, meaning the income statement, balance sheet and cash flow. The second, Select Ratios, is his decision: he either specifies which ratios to calculate or uses "all" when he wants a comprehensive analysis. The third, Interpretation, belongs to the skill, which calculates the ratios and provides industry-standard interpretations of them. If his client cares only about debt, he can name debt-to-equity and interest coverage at step two; for a full review, the single word "all" covers it.